Members' email addresses come back as part of Claude Academy enrollment data in the Admin API for Claude Enterprise. A training coordinator building a report on enrollments would receive those addresses along with the enrollments themselves. The permission that opens this data on an Enterprise Admin API key is a single read scope named `read:academy`.